`evidence_against` is a list of strings that the claude-for-manufacturing plugin's supplier-caused flag contract requires even when the list is empty. The skill that emits the flag, `root-cause-capa`, produces ranked candidate causal chains with supporting and contradicting evidence, never a single unqualified verdict. Were only the supporting side passed on, `supplier-quote-request` would receive a confident claim built from a ranked hypothesis, and a supplier could be accused on half the picture.

```yaml
evidence_against:
  - "Spindle load telemetry rose across the run on both lots, which a material-only cause does not explain (historian-20260901.csv)."
```